An engineer at a real-estate startup has an agent drafting property descriptions. To see its progress, he wrote a shell loop that lists the session's events, sleeps, and lists them again, and he compares the results by eye.

The loop is unnecessary. For Claude Managed Agents, the `ant` CLI has a streaming command that follows a session while it runs:

```bash
ant beta:sessions:events stream --session-id session_01JZCh78XvmxJjiXVy3oSi7K --format jsonl
```

With `--format jsonl`, this command writes each event to stdout, the standard output stream, as the event arrives. The value of `--session-id` is the `id` returned when the session was created with `ant beta:sessions create`. The related `ant beta:sessions:events list` command suits reading the conversation once the agent has replied, while `stream` suits watching the work in progress.